The Anthropic PHP SDK installs with `composer require "anthropic-ai/sdk" "guzzlehttp/guzzle:^7"` and provides the classes `Anthropic\Client` and `Anthropic\Messages\Model`. Calling `$client->messages->create` sends a Messages API request using named arguments, and the token limit is spelled `maxTokens` in camelCase. The reply is in `$message->content`. This script calls Claude Opus 5.6:

```php
<?php

require 'vendor/autoload.php';

use Anthropic\Client;
use Anthropic\Messages\Model;

$client = new Client();
$message = $client->messages->create(
    model: Model::CLAUDE_OPUS_5_6,
    maxTokens: 1024,
    messages: [['role' => 'user', 'content' => 'Hello, Claude']],
);
print_r($message->content);
```